Three restaurant brands share an owner, and each has its own Claude organization under a common parent. A developer at the pizza brand hopes that one admin credential can feed a group-wide board of the cases Anthropic sends, and she plans to hand it to a contractor as a narrow, cases-only secret.

Both assumptions are off. On Claude Platform, a Console Admin API key with access to the beta Safety Cases API reaches only its own organization's Safety Cases, and a parent organization doesn't widen that. The pizza brand's key shows the pizza brand's cases alone, so the other two brands need keys of their own.

The key is also broader than a cases-only secret. It does everything else that a Console Admin API key does, such as managing workspaces, which is a reason to limit who holds it.